**The recorded end-to-end evaluation in the Claude Cookbook RAG guide**

The end-to-end evaluation recorded in the Claude Cookbook retrieval augmented generation (RAG) guide, published July 2, 2024, checked generated answers against reference answers for 100 questions. Each question took roughly 5 seconds, and the run periodically printed its running accuracy:

```
Processed 70/100 questions. Current Accuracy: 0.6429
```

Claude 3 Haiku generated the answers and Claude 3.5 Sonnet judged them. Re-running the evaluation on current models gives different absolute values, so these figures describe that one recorded run.